# Code review: collecting RBAC Group shares of a Plugin

A teammate at a Claude Enterprise organization wants every share of a member-owned Plugin that went to an RBAC Group. The submitted script calls List Plugin Shares in the Plugins API and filters the results afterward:

```bash
curl https://api.anthropic.com/v1/organizations/plugins/$PLUGIN_ID/shares \
    -H "Authorization: Bearer $ANTHROPIC_API_KEY"
```

**Missing version header.** The request sends neither `anthropic-beta: ce-plugins-2026-09-01` nor `anthropic-version`. The beta header is optional, but a request that lacks it must include `anthropic-version`. The plain working call adds `-H 'anthropic-version: 2026-10-21'` to the lines above.

**Only the first page is read.** `limit` defaults to 20, so a Plugin with more shares is cut short. The script should check `next_page` in each response and, whenever it is a string rather than null, send it as `page` (2048 characters at most).

**Filtering belongs in the request.** The `target_type` parameter returns shares of a single kind: `organization` for every member, `rbac_group` for one RBAC Group, or `organization_member` for one member.

**Request volume matters.** All Plugins API `GET` and validation requests share 300 requests per minute for the organization the key was created in, or for the parent organization if the key has none. Raising `limit` to its maximum of 100 reduces the number of calls.

Revised first request:

```bash
curl "https://api.anthropic.com/v1/organizations/plugins/$PLUGIN_ID/shares?target_type=rbac_group&limit=100" \
    -H 'anthropic-version: 2026-10-21' \
    -H "Authorization: Bearer $ANTHROPIC_API_KEY"
```